Workspace-per-tenant is the layout that gives a multitenant application hard data isolation on the Claude Files API, where files are separated only by workspace. Each tenant gets a workspace of its own, so its uploads are cut off from every other tenant's. Two platforms add a step: on Claude Platform on AWS and on Claude Models on Google Cloud (Anthropic managed), the cloud provider's IAM controls access to workspaces. Review how access works on those platforms before counting on workspaces to keep tenants apart.